After eight rounds of prompt edits, a brewery's Claude-powered wholesale-order parser scores 71% on the 40 cases kept to hold down testing costs. The original prompt scored 88% on all 250 cases, and the developer fears the work made things worse.

Those two figures can't be compared. When an eval of a Claude API app is trimmed to its top K discriminating cases, the ones that carry signal between rounds, the subset and the full set are different populations. The trim removed cases that always pass or always fail.

The schedule for a trimmed eval has two tracks. The improvement loop runs only the K cases, every round. The full set runs twice in total, once on the baseline and once on the winner at the end as confirmation. The developer therefore runs the final prompt on all 250 cases and sets that result against the 88%.